**I already keep my dev server running in my own terminal. Can the Claude Desktop Code tab just show it without starting a second copy?**

It can. Write an entry in `.claude/launch.json`, the preview server configuration file, that has a `url` and no command. Leaving out the command means setting neither `runtimeExecutable` nor `program`:

```json
{
  "version": "0.0.1",
  "configurations": [
    {
      "name": "my-app",
      "url": "https://app.localhost:3000"
    }
  ]
}
```

Given an entry like this, Claude attaches the preview to the server you are running and does not launch one itself. The address must use `http` or `https` with no username or password in it, and a localhost address such as this one must be the origin only, with no path or query.